**License terms for the Claude Desktop application**

Anthropic's Commercial Terms of Service (anthropic.com/legal/commercial-terms) cover use of the Claude Desktop application. This includes Claude Desktop on third-party (3P) mode, the mode in which the app routes model inference through a provider that the customer configures, such as Amazon Bedrock or Microsoft Foundry. Running the app in 3P mode does not take it outside the Commercial Terms.